# Request review: improving a variance prompt for Claude

An analyst's first draft, meant for the team's Variance review project in Claude:

```
Write up this month's variances for cost center 410.
```

**Choice of month.** For a first task, pick something that uses connected sources and is easy to check. The current month is a weak test. A closed month, where the cause of each variance is known, lets the analyst judge the explanations. That month's approved commentary should be kept out of the project for the test.

**Audience and form.** The draft names neither. A doc fits a controller who will read closely and edit, slides fit a presentation, and a dashboard fits a team checking numbers through the close. Changing format later means rewriting the sentence that asks for a doc, and a dashboard also names the ledger as the source in place of the export.

**Sources.** The request should point to the budget-vs-actuals export, follow the commentary template's order, and ask for the export row behind each figure above the threshold.

**Gaps.** Anything the data doesn't explain, or the budget owner hasn't confirmed, should be marked "To confirm" rather than filled in, with assumptions listed at the end.

**Standing rules.** Some requirements also belong in the project's instructions, which every chat in the project uses: numbers only from project files or the connected ledger, each with its export row or account; materiality at over 10% or $10,000; a positive variance on an expense line counted as unfavorable; template order. They also tell Claude to say when something is unavailable rather than estimate, to post nothing to the ledger, and to give no tax or audit advice.